A product marketer at a pet-care startup already has sales numbers for her segment. What she lacks is the story behind them: why the category is growing, which trends are just appearing, and how rivals are positioned.

Those are qualitative questions, about explanation and context, and the Euromonitor Passport connector for Claude handles them. Users can ask it to explore expert analysis, emerging trends, growth drivers and competitive context. The material comes from Passport's narrative research, the written analysis that sits alongside Euromonitor International's data. She can ask Claude in ordinary words what is driving growth in her segment, then follow up on competitors, provided her company's active Passport subscription covers that industry and region. The same connector also answers quantitative questions if she later wants statistics.